A company that writes maintenance summaries for property-management firms plans one Claude Platform workspace per client firm and is choosing a cloud. The lead developer wants to know what actually stops one firm's job from landing in another firm's space.

The answer depends on the platform. On Claude Platform on AWS, IAM (identity and access management) policies can limit each IAM principal to a single customer's workspace, so the cloud does the enforcing. That control has a gap: a Claude Console session spans the whole organization, and some Console pages bypass IAM checks.

On Claude Models on Google Cloud (Anthropic managed), the enforcement falls to the application. With one workspace per customer there, separation holds only if the developer's code sends the correct workspace ID, so the lookup from client firm to `wrkspc_` ID deserves thorough tests.